An `invalid_request_error` with status 400 greets code that insists on a tool call after moving from Claude Fable 5 to Claude Fable 5.2, whether it is sending a message or counting tokens. The culprit is a `tool_choice` of `{type: "any"}` or `{type: "tool", name: "..."}`, both valid on the older model. Forbidding tools for one turn still works through `{"type": "none"}`, and `auto` continues to be accepted on `claude-fable-5-2`.